**Pairing session: a first streamed reply from Claude in Ruby**

Two developers are adding a recipe suggester to a Ruby app that calls the Claude API through the Anthropic Ruby SDK, using `claude-opus-5-6`.

**Newcomer:** I want the words to appear while Claude is still writing them. My plan is to keep `client.messages.create` and add `stream: true`.

**Mentor:** That call won't run. In the Ruby SDK, giving `stream: true` to `client.messages.create` raises `ArgumentError`. Streaming has its own method, `client.messages.stream`. If we needed a beta feature, it would be `client.beta.messages.stream(..., betas: [...])`. We don't, so here is the whole thing:

```ruby
stream = client.messages.stream(
  model: :"claude-opus-5-6",
  max_tokens: 64000,
  messages: [{ role: "user", content: "Suggest a dinner using lentils" }]
)

stream.text.each { |text| print(text) }

message = stream.accumulated_message
puts message.usage.output_tokens
```

**Newcomer:** What does `accumulated_message` give me?

**Mentor:** The finished message, built up from the stream. The call waits until the stream is over, and then `message.usage.output_tokens` tells you the final number of output tokens.

**Newcomer:** I'd rather show that count at the top, above the recipe. Can I move those two lines up?

**Mentor:** Not above the loop. Waiting for the end means the stream has been consumed by the time the call returns, and `stream.text` yields nothing on a consumed stream. You would see a number with no recipe under it.

**Newcomer:** So the sequence is create the stream, loop over the text, fetch the message, read the usage.

**Mentor:** Yes. The final count is only there once the stream has ended, so it is naturally the last thing we print.